Greenhouse sensors from one manufacturer dump their readings as raw bytes that no text editor can display. A developer building a crop monitoring service wants an agent to examine those dumps, and wonders whether non-text input is ruled out.

It is not. Binary files can be mounted in the sandbox of a Claude Managed Agents session (the feature is in beta), and the agent can process them with appropriate tools. On the Claude API the route is the same as for a text file: upload through the Files API, then attach the file as a resource. This Python snippet adds a dump to a `session` that is already running:

```python
file = client.files.upload(file=Path("sensor_dump.bin"))

resource = client.beta.sessions.resources.add(
    session.id,
    type="file",
    file_id=file.id,
)
```

The returned `resource.id` is the value used to remove the file from the session later.